`rbac_group_id` is the RBAC group, or team, that a row's usage is attributed to in the legacy Claude Enterprise endpoint `GET /v1/organizations/analytics/user_usage_report` (scope `read:analytics`). It is populated only when `rbac_group_id` is in `group_by[]`. The value uses the tagged `rbac_group_...` spelling that the activity resources use, so it round-trips as an `rbac_group_ids[]` filter value. A null value is the single unassigned row, covering users in no group on that UTC day.

```bash
curl -G https://api.anthropic.com/v1/organizations/analytics/user_usage_report \
    -H "Authorization: Bearer $ANTHROPIC_API_KEY" \
    -d 'starting_at=2026-09-01T00:00:00Z' \
    -d 'group_by[]=rbac_group_id'
```